Flai Google, the Google Analytics and Google Ads analysis plugin from FlaiData, carries the Verified developer tier on its Claude marketplace listing. The marketplace explains the label this way: "Verified plugins come from developers whose identity Anthropic has verified." For Flai Google, the developer in question is FlaiData, which is named on the listing as the maker.